Two rival bicycle-share operators use the same Claude-powered rider-help bot, and each wants safety data written to storage in its own cloud account. The developer's first sketch keeps both operators in one shared workspace and tags requests by operator name.

Enterprise Frontier Safeguards (EFS) on Claude Platform handles this through workspaces instead. For a customer's own bucket, the developer links a workspace to that customer alone, with the customer's bucket and any key of theirs attached, and sends that customer's traffic through it. Two operators with their own buckets therefore mean two linked workspaces, each carrying one operator's requests.

Each bucket can be in Amazon S3 or Google Cloud Storage, and each operator's team reviews its own Safety Cases. Once a workspace has used a bucket, the developer can't delete that storage destination.